**Shape of a Get Project Usage response**

Get Project Usage (`GET /v1/organizations/analytics/projects`), a beta Claude API endpoint for Claude Enterprise organizations with a `read:analytics` key, answers a successful request with a JSON object holding `data` and `next_page`. `product`, `rbac_group_id`, `rbac_group_name` and the row-level `user_id` are optional. This 200 response uses placeholder values:

```json
{
  "data": [
    {
      "attributed_list_price": "attributed_list_price",
      "created_at": "2019-12-27T18:11:19.117Z",
      "created_by": {
        "email_address": "email_address",
        "type": "user_actor",
        "user_id": "user_id"
      },
      "currency": "currency",
      "distinct_session_count": 0,
      "distinct_user_count": 0,
      "estimated_overage_spend": "estimated_overage_spend",
      "message_count": 0,
      "project_id": "project_id",
      "project_name": "project_name",
      "project_status": "active",
      "product": "product",
      "rbac_group_id": "rbac_group_id",
      "rbac_group_name": "rbac_group_name",
      "user_id": "user_id"
    }
  ],
  "next_page": "next_page"
}
```